**Screen reader mode and terminal scrollback in Claude Code**

Screen reader mode, Claude Code's opt-in plain-text interface, leaves everything Claude Code prints in the terminal's scrollback. You can go back over earlier turns with your screen reader's review commands or with the terminal's search. In this mode Claude Code ignores the `tui` setting and prints scrolling text rather than using fullscreen rendering. Attached background sessions are the exception: attaching with `claude attach` or from agent view enters the terminal's alternate screen, which has no native scrollback.